**Scripting a post-deploy check for file storage. Which log strings should it match?**

A self-hosted Claude Managed Agents server tests its file store at startup, and your script has three outcomes to handle:

1. `the file store works: the server wrote, read and deleted an object` means the store is ready for the Files API, which is in preview.
2. `the file store failed its check` means it isn't ready. Print that line's `error` field, because the cause is there.
3. Neither line appears. Don't count that as success: read the server logs to check that the server started at all.

Filtering with `grep 'file store'` catches both messages, on Docker Compose and on Kubernetes alike.